**I'm new to this and cloned the Sentry autofix quickstart. Where do I start, and what do `start.sh`, `.claude/settings.json` and `CLAUDE.md` each do?**

Start with `start.sh`:

```bash
cd managed-agents/sentry-autofix
./start.sh
```

In the Sentry autofix quickstart for Claude Managed Agents, that script installs or updates Sentry's plugin for Claude Code and then launches the guided setup. `.claude/settings.json` enables the plugin at project scope. The plugin gives the setup conversation an authenticated Sentry MCP connection, which lets Claude list your organizations and projects for you to choose from.

`CLAUDE.md` is the reference document. It holds the full setup walkthrough that the guided setup follows, a debugging table, and extensions.